To fill in a net-new company list with a single call, Claude names seven fields up front: `primaryWebsite`, `employees`, `revenueRange`, `subIndustry`, `technologies`, `raised` and `location`. Without that, a `ProspectorCompany` query in Common Room hands back just `id` and `name`. Recent news falls outside Prospector's coverage, so funding, product launches and leadership changes are gathered by a quick web search on the top 3–5 companies. The Common Room plugin's prospect skill lays this out as Step 3.5, "Fill In Net-New Results".